**Fetching an MCP server's tools in Python**

To learn which tools a Model Context Protocol (MCP) server offers, Python code asks the client session, the connection object from the MCP Python SDK. The session has a built-in function for this, and the tools are found in the `tools` attribute of the result it returns. A custom MCP client class packages the call and the attribute access into one async method:

```python
async def list_tools(self) -> list[types.Tool]:
    result = await self.session().list_tools()
    return result.tools
```

Both the wrapper method and the session function are named `list_tools()`.